**Q: Before I try it on a real site, I'd like to know what I'm in for. What happens after I run `/scrape` in the Zyte Web Data plugin for Claude Code?**

Once you give `/scrape` a URL and a description of the data you want, Zyte Web Data walks you through five stages:

1. Defining the extraction schema, which sets out the fields to collect.
2. Analyzing the website structure.
3. Creating a Scrapy project.
4. Generating page object code, which performs the extraction.
5. Assembling the spider, the program that crawls the site.

Deployment is not among these five stages. Sending a finished spider to Scrapy Cloud uses a different command, `/scrape-deploy`.